The digest file written by the reg-feed-watcher skill, part of the regulatory-legal plugin in Anthropic's claude-for-legal repository, matches the chat output in content and format. It carries the work-product header, the source tags on each item and the verify-citations footer. If a file for today already exists at the path, the skill does not overwrite it. It appends a new section under a timestamped subheader, since the same day may see multiple runs, such as a morning digest and an ad-hoc check.